Monday morning brings complaints that a homework-feedback agent stalled over the weekend. The on-call developer considers building a small tool to fetch sessions and sift through their events, then looks for a quicker route.

Claude Code can do this work by running the `ant` CLI. The condition is that the CLI is installed and authenticated. The developer then asks in plain language, for example: "List my recent agent sessions and summarize which ones errored," followed by "Pull the events for session `session_01...` and tell me where the agent got stuck." Claude Code runs `ant` commands, parses their structured output and uses the results to complete the request, with no custom integration code. The same approach works on other Claude API resources, as in "Upload every PDF in `./reports` to the Files API and print the resulting IDs."